A chain of veterinary clinics counts Claude adoption from its own sign-in logs. The developer compares that count with Anthropic's daily figure, finds a mismatch, and needs a tooltip explaining what the official number means.

The Claude Enterprise Analytics API, for Claude Enterprise organizations, defines daily activity by what a person did. A user is active for a day when any one of these is true:

- They sent at least one chat message in Claude.
- They had at least one Claude Code session, local or remote, that was associated with the Claude Enterprise organization and included tool use or git activity.
- They had at least one Cowork session with tool use or message activity.

Signing in is not one of the three conditions. A Claude Code session with neither tool use nor git activity does not qualify on its own either, so the tooltip can simply list these rules.